`ocsf_json_enabled` is an NVIDIA OpenShell setting meant to turn on OCSF JSON export, a structured audit log of sandbox events. The openshell-policy project in anthropics/claude-quickstarts found that on OpenShell 0.1.2 under the docker driver, no such JSON was ever written. It set the key globally, created a sandbox and made a network request from it:

```
openshell settings set --global --key ocsf_json_enabled --value true
```

The supervisor logged `OCSF JSONL logging toggled`, yet no `/var/log/openshell-ocsf.*.log` existed in either the supervisor or the workload container, and no error was logged.